**My log shows the same version number after updating**

*I change the system prompt of a Claude Managed Agents agent through the Anthropic Go SDK, get no error, then print `agent.Version`. It hasn't moved. Did the update fail silently?*

You're printing the variable you held before the call, which still describes the version you started from. `client.Beta.Agents.Update` returns a separate agent object along with an error. Capture both, check the error first, and read `Version` from the returned object:

```go
updatedAgent, err := client.Beta.Agents.Update(ctx, agent.ID, anthropic.BetaAgentUpdateParams{
    Version: anthropic.Int(agent.Version),
    System:  anthropic.String("You are a helpful coding agent. Always write tests."),
})
if err != nil {
    panic(err)
}
fmt.Printf("New version: %d\n", updatedAgent.Version)
```

`updatedAgent.Version` is the number of the version created by an update that changed the agent.